Fitch Solutions, a plugin in the Claude marketplace, includes ten tools with the `cs-` prefix among its 18 listed tools. They are:

- `cs-get-article-headlines`
- `cs-get-articles-content`
- `cs-get-business-profile`
- `cs-get-companies`
- `cs-get-core-scores`
- `cs-get-credit-views`
- `cs-get-cs-views`
- `cs-get-deals-and-tranches`
- `cs-get-event-risk`
- `cs-get-key-metrics`

The plugin's other eight tools have names that begin with `rdr-`.